Five teams at an online bookstore deploy into the same AWS account, and most of their engineers can create IAM roles. The developer of the store's Claude-based recommendation chat is picking an account for the bucket that will hold the workspace's safety data, and the shared one looks convenient.

She should weigh who else works there. With customer-owned storage, part of Enterprise Frontier Safeguards (EFS, in beta) on Claude Platform, anyone in the bucket's AWS account who can create IAM roles, or who has wide Amazon S3 and AWS KMS permissions, can do three things: read the Transcripts and Safety Case files, delete files, and cut off Anthropic's access. The same caution applies when the account holds more than one customer-owned storage bucket.

Anthropic recommends a dedicated account that holds only this bucket and that no other Anthropic organization has used for customer-owned storage.